The Claude Financial Data Analyst is primarily designed for financial analysis, but its README says the assistant can be adapted to other fields. Five are listed: environmental data analysis, sports performance tracking, social media analytics, educational progress tracking, and health and fitness monitoring. The last of these involves processing personal health data from wearables and charting metrics like steps, heart rate and sleep patterns.